Telling Claude to answer directly is one way to reduce adaptive thinking on Claude Platform, but on Claude Sonnet 5.6 it carries a risk: calculations with several steps can come out wrong. A developer who wants that model to reason less has a recommended route. The prompting guide for Claude Sonnet 5.6 contains system prompt text for this purpose, and the conversation should start with it.